**Q: After I installed the skill-creator plugin, Claude Code's summary said `Run /reload-plugins to apply.` Do I have to type that? And then I saw a warning about re-reading the conversation.**

You don't need to type the first one. When the install summary shows `Run /reload-plugins to apply.`, Claude Code goes on to perform that reload for you. The warning is where you step in. If the reload says your next message would re-read the conversation, enter this to make the plugin's skills available in the current session:

```text
/reload-plugins --force
```

From there you can ask Claude to evaluate an existing skill with skill-creator.